**I assumed Customers & Distribution in the initiating-coverage template was purely about who buys the product. Does how the company sells go somewhere else?**

No, selling is covered in that same section. In the report template of the initiating-coverage skill, from Anthropic's anthropics/financial-services repository, Customers & Distribution includes both a Customer Base part and a Go-to-Market Strategy part.

Customer Base gives the total number of customers, the segments (Enterprise, Mid-Market, SMB), a geographic breakdown, and case studies or testimonials. Go-to-Market Strategy covers sales channels such as direct and partner, the sales cycle and CAC (customer acquisition cost), key partnerships for distribution, and marketing strategy.